A university lab welcomes new graduate students each term. Rafael, the lab's research engineer, keeps a sticky note of who still has to be put into the lab's workspace in its Anthropic organization, and the note is usually out of date.

He can replace it with two beta methods from the Anthropic TypeScript SDK, found under `client.beta.organization.workspaces.members`. `add` puts a user into a workspace and returns a `BetaWorkspaceMember`. `list` shows who is already there and returns a `BetaWorkspaceMembersPage`. Both take the workspace ID first and share the path /v1/organizations/workspaces/{workspace_id}/members.

```ts
// client: the SDK client; params: the request parameters
const members = client.beta.organization.workspaces.members;

const page = await members.list(workspaceID, { ...params });  // GET
const member = await members.add(workspaceID, { ...params }); // POST
```

Rafael's script lists the current members, compares them with the term's student list, and calls `add` for each person who is missing.